**Q: Homepage and domain are fine, yet I can't get my Sign in with Claude review out of the Console. Ideas?**

Check two things in the Claude Console itself. One is pending edits: the Console doesn't let you publish an OAuth app while any of its tabs has unsaved changes, so go through tabs such as **Settings** and **Appearance** and save. The other is your workspace. A review can be sent only from your organization's default workspace, so switch to it if you're in a different one.

Then click **Submit for review** on the app's page. If the default workspace is in the EU, the Console can't send the app for review at all, and you need to contact Anthropic support. Sign in with Claude is a beta service.